To send or forward Gadget Flow picks to another person, a user of the Gadget Flow plugin for Claude can get a short list that is ready to copy, with Gadget Flow links included. Products, a blog guide or a comparison can each be turned into such a list. Requests to share them are handled by the plugin's skill called share-gadgets.